**People call tool-result clearing "free." My agent hits a slow, rate-limited API all day. Is it free for me too?**

The clearing edit itself has no inference cost, but re-fetching can cost you. With the Claude API's beta `clear_tool_uses_20250919` edit (enabled by `context-management-2025-06-27`), old tool results are replaced with placeholders, and an agent that needs that content again has to repeat the call. Re-reading a local file is nearly free. Re-calling a rate-limited or slow API is not.

A run with clearing may also make more tool calls than one without it, because some results get cleared before the agent has finished with them. Adjusting `keep` (how many recent results survive) and `trigger` (the input-token threshold) shifts how much the agent re-fetches. Clearing also invalidates cached prompt prefixes.